Some MCP hosts may not have moved to CIMD (Client ID Metadata Document) yet, and supporting them calls for the older fallback. The server exposes a `registration_endpoint` and keeps client records; a host finds the endpoint, POSTs its metadata, receives a `client_id` and carries on with the auth-code flow. Apart from not fetching a `client_id` URL, the server does the same work as under CIMD. This fallback is Dynamic Client Registration (DCR), which spec 2025-11-25 lowered to MAY, as the auth reference in Anthropic's mcp-server-dev plugin explains.